**A filter that strips blank content from chat history**

Some applications tidy stored turns by removing anything that looks blank before the next request. On Claude Fable 5.2, that filter has to leave the model's reasoning entries alone: `thinking` blocks are passed back as received on every turn, even when they are empty. Preserving them doesn't carry the reasoning to an older model, however. A conversation handed to Claude Fable 5.1 by a fallback or router proceeds without the blocks that Claude Fable 5.2 wrote.